Ten Claude API requests go out with prompt caching enabled and a supposedly identical prefix, yet `response.usage.cache_read_input_tokens` in the Python SDK is zero every time. Three checks follow. Does the system prompt contain a UUID or the result of `datetime.now()`? Is any content built by `json.dumps()` without sorted keys? Does the set of tools change from one request to the next? Any of these can alter the prefix, and caching matches it byte for byte. Such a cause is called a silent invalidator.